Early in a long Claude Code session, a data engineer explains that one legacy table must keep its column order. Much later she worries that this detail will be lost when the session gets summarized, so she keeps a text file of reminders to paste back in.

The summarizing she is worried about is compaction, and in Claude Code it can be directed. Directing compaction means guiding it so that its summaries keep what matters, which in her case is the column order rule and the decisions made so far. That addresses the problem at the summary itself, where her reminder file only patches it afterward. The Claude Academy course Claude Code in Action covers directing compaction among its steering skills, next to plan mode for scoping work and the rewind menu for course correction.